**The "Build an async tool loop" tutorial shows its code in several chunks. Are those separate files, or alternatives I pick between?**

Neither. The program comes in five parts, and all five go in one file, in the order given. Together they make one loop for async tools on the Claude Messages API, the feature where your application answers a slow tool call right away with a `tool_result` block whose `status` is `"running"` and sends the outcome later. The tutorial has the program in eight languages: Python, TypeScript, C#, Go, Java, PHP, Ruby and Rust. Choose your language, assemble the five parts and start from there.